**Timeline puzzle. Compaction A, then Claude thinks on turn 20, then compactions B and C, with turn 20 kept both times. Which ones need a model with preserved thinking?**

B and C, both of them. With Claude API compaction (beta header `compact-2026-09-04`), a thinking block depends on every compaction request that ran after it was produced. If B ran on a model without preserved thinking, running C on the right model doesn't make turn 20's thinking valid. Compaction A came before that thinking existed, so it doesn't count against it.

One way to avoid tracking this per block is to send every compaction request to the model the conversation uses, for example `claude-opus-5-6` throughout. The other conditions still apply: kept turns follow directly and unchanged, and `system` and `tools` stay the same.